When one aggregated row per entity across several days is more useful than a single day's numbers, the Claude API's Get Chat Project Usage endpoint offers rollup mode. It switches on when the request carries `starting_date`, the first day of the range, which is itself included. That day is written in UTC as YYYY-MM-DD and cannot precede 2026-01-01. The single-day `date` parameter must be left out of such a request. Access takes a Claude Enterprise plan and a `read:analytics` key.

```
GET /v1/organizations/analytics/apps/chat/projects?starting_date=2026-01-01&ending_date=2026-02-01
```